The head of IT at a university gets two requests on the same day: the budget office wants "the one for finance," and a chemistry lab wants "the one for science." Anthropic's Claude lineup isn't divided that way. In its July 24, 2026 article on model selection, Anthropic wrote, "We don't recommend one model class for finance and another for science." Its model classes don't specialize in one type of work, because every Claude model is trained to excel in areas like coding, agentic tasks and knowledge work. The main difference across classes, Anthropic said, is how hard a problem they can reliably carry and what that capability costs in price and speed. The IT head would ask each group about task difficulty, budget and speed instead of subject.